The founder of a budgeting app is entering a new region and has only guesses about which apps she will really be up against there. She wants to find them, keep watching the important ones, and see how her app compares.

The AppFollow AI Toolkit plugin in the Claude marketplace handles this with its `competitors` skill and the matching `/competitors` command. They find an app's real competitors in one region, and the skill can do so on one or both platforms. The founder chooses which of the competitors matter, and the chosen ones are added to tracking. The result is a competitive audit that covers share of search across live store results, newly discovered rivals, category position, and 30-day rating velocity.